**What a coding agent can rely on everywhere**

A coding agent that must run unchanged on five providers can use the bash, text editor and memory tools, 1M context windows, streaming, token counting, extended or adaptive thinking with effort, and 5-minute or 1-hour prompt caching. Messages, tool use, citations, PDF input and search results blocks also qualify. All are GA on Microsoft Foundry, Vertex AI, Amazon Bedrock, Claude Platform on AWS and the Claude API. The exception is `bedrock-runtime`, Bedrock's only endpoint for Claude Opus 5.6, Sonnet 5.6, Fable 5.2 and Mythos 5.2, which has its own limits and unconfirmed token counting for the last two.